**Matching the library version to the reference model**

Anyone mapping query cells onto a pre-trained reference model is advised to run the scvi-tools version with which that model was trained. Working under another version of the library is the named cause of the issue called "Version mismatch", and going to the training version is the solution. This pairing of cause and fix sits in the troubleshooting table for scArches (single-cell architecture surgery, a way to map new data to existing atlases without retraining from scratch), within the scvi-tools skill of Anthropic's bio-research plugin.